**Deciding first, then acting, in an Agent Skill**

One Agent Skill on Claude Platform may serve requests that need entirely different procedures, so its instructions should begin by having Claude work out which kind of request it faces. Take document modification. For new content, Claude uses the docx-js library, builds the document from scratch and exports it to .docx format. For existing content, Claude unpacks the document, modifies the XML directly, validates after each change and repacks when complete. Guiding Claude through a decision point and into the matching branch is the conditional workflow pattern.